An online course publisher drafts entire workbooks by queuing many jobs at once on Claude Opus 4.7. Its configuration lets each job produce as much text as the developer could get, and she wonders whether that setting survives the move to Claude Opus 5.6.

These grouped jobs are batch requests, and the migration to `claude-opus-5-6` sets a ceiling for them: limit each batch request to 128,000 output tokens. The figure is per request, so she should go through the job templates and lower any that ask for more. A workbook too long for that limit could be split by chapter into separate requests.

The step applies to code coming from Claude Opus 5.5, 5, 4.8, 4.7, 4.6, Claude Sonnet 5.5, or Claude Sonnet 5. Thinking on Claude Opus 5.6 counts toward `max_tokens`, so her estimates should include it.